Changes made seconds ago may not be in effect yet: fresh IAM grants and newly enabled services can need a moment. Keep that in mind when an opening request to Claude Models on Google Cloud (Anthropic managed) is rejected with a permission error. Two checks apply, both on the project that the request targets. The API service `claude.googleapis.com` should be enabled there, and the caller should have either `roles/claude.admin` or `roles/claude.user`.

```bash
gcloud services list --enabled --project=my-project-id
```